Six ukulele cases have sat in a music store without a sale for weeks, and the owner asks how many days that stock will last. Under the inventory-planner skill in Anthropic's small-business plugin, the question has no answer: an item with zero velocity (no units selling per day) has no days of cover.

Days of cover is stock on hand plus units on order, divided by a daily sales rate. Dividing by zero produces either an error or an absurd number, and since nothing is selling, nothing is running out. The skill tells Claude to skip the cover calculation entirely and send the item straight to the slow-mover list along with the cash tied up in it. The one exception is an item covered by a season that the owner has named.